**Q: Our Go service has had the same `MaxTokens` value since the Claude Haiku 4.5 days. Can it stay as is on Claude Sonnet 5.6?**

Revisit it. Compared with Claude Haiku 4.5, Claude Sonnet 5.6 produces about 30 percent more tokens for the same text, with the exact amount depending on the content. A limit sized for your old responses now covers less text. The same increase applies when you come from Claude Sonnet 4.6, Sonnet 4.5 or Sonnet 4.

The parameter is `max_tokens` in the API, `MaxTokens` in the Go and C# SDKs, and `maxTokens` in the Java and PHP SDKs. Update your cost estimates at the same time, since they rest on the old token counts too.